A market research agency reuses one claude.ai project for successive clients. In March its label said `CC-4410`; on April 1 a script changed it to `CC-2075`. The developer worries that March's spend will now move to the new client's invoice and has started drafting an export to freeze the old numbers.

Reports already keep the two periods apart. The label is a project tag, a beta feature of Claude Enterprise that pairs a tag key such as `cost_code` with a value. Usage in a project counts toward the value that the project had when the usage occurred. March's usage stays under `CC-4410`, and usage after the change counts under `CC-2075`.

The same rule makes timing matter. If the script runs three days late, those three days count toward the old value, so the developer should change the tag through the Admin API when the work changes hands.